**Our help desk asked me to attach a "diagnostic report" to my Claude for Government ticket. I've clicked all over the web portal and can't find one, and I don't see a Help menu on my Windows machine either.**

The report comes from Claude Desktop, not the web portal. Open Claude Desktop, go to **Help > Troubleshooting > Generate Diagnostic Report**, and click **Export to file**. On Windows and Linux, **Help** is inside the application menu (☰), which is probably why you missed it. Before you attach the exported file to your ticket or share it, review what the report contains so that you know what you are sharing.